**An organization mismatch on Slack Enterprise Grid**

Wen leads a research division with its own Claude organization inside a company that runs Slack Enterprise Grid, where many workspaces sit under one Slack organization. When Wen tries to link a Claude account in the division's workspace, the browser refuses, and Claude's DM is titled "This workspace isn't set up for your Claude organization yet".

Claude Tag, the Claude app in Slack, uses that title for an organization mismatch when the workspace is covered by an Enterprise Grid pairing rather than paired on its own. A workspace with its own pairing gets "This workspace is connected to a different Claude organization" instead. The Grid version of the DM adds an option: a Slack admin of the workspace can pair that one workspace with Wen's organization by sending:

```
@Claude connect
```